Password-reset emails eat a noticeable share of support time for a birdwatching journal run by one developer. Many users mention that they already have a Claude account, and she would like to let them in with that.

Signing in with Claude does this. It launched in beta on December 16, 2026, and let users sign up or sign in with their Claude account from a developer's connector, app, or website. The journal is a website, so it qualifies.

The path announced that day had three steps:

1. Create an app for signing in with Claude in the Claude Console. No access request was needed.
2. Test it with up to 10 test users.
3. Publish it for review.

She picks a handful of regular birders as testers, staying within the limit of 10, and publishes for review once the flow works.